`exportType` is a value that the TRES MCP GraphQL API returns for a TRES Finance report when `availableReportTypes` is called. The tres-report-advisor skill, part of the TRES Finance plugin for Claude Code, tells Claude to always include the `exportType` when it recommends a report. The stated purpose is to let users reference it in the API or in their automation setup.